# Anatomy of a streamed Claude Agent SDK response

A hosted agent needs a wire format for its output. The HTTP server in the Claude Cookbook notebook "Hosting your agent" (May 22, 2026), which wraps a Python Claude Agent SDK research agent, uses a line-based event stream. One SDK message becomes two lines: `event: message`, then `data:` followed by JSON. A last pair, `event: done` and a `data:` line with nothing after it, closes the stream. Shortened, a response ends like this:

```
event: message
data: {"content": [{"text": "Sure! Here's a summary ..."}], ..., "type": "AssistantMessage"}

event: message
data: {"subtype": "success", ..., "type": "ResultMessage"}

event: done
data:
```

Since all messages share the event name `message`, a client tells them apart by the `type` field inside the JSON, which names the SDK message kind.

**AssistantMessage.** The agent's reply travels in this kind. Its `content` is a list of blocks, and the reply sits in a block's `text` field. Not every block has text: the notebook's output also shows a block holding `thinking`, and blocks holding a tool call's `name` and `input`. Beside `content` are `model`, `parent_tool_use_id`, `error` and `usage`.

**ResultMessage.** This kind is the closing summary of the run and comes immediately before `event: done`. Its fields fall into four groups:

- Outcome: `subtype`, `is_error`, `stop_reason`
- Timing and effort: `duration_ms`, `duration_api_ms`, `num_turns`
- Identity and spending: `session_id`, `total_cost_usd`, `usage`
- Output: `result`, `structured_output`

A successful run in the notebook, on `claude-sonnet-4-6`, showed `"subtype": "success"`, `"is_error": false` and `"stop_reason": "end_turn"`.